Compaction support in the Anthropic Go SDK grew over two September 2026 releases. On 2026-09-15, release 1.73.0 introduced signed compaction blocks and a `compaction` parameter, which were in beta. On 2026-09-18, release 1.74.0 gave the SDK's tool runner its own compaction method, named `CompactBeforeNextTurn()`, so Go code that calls it needs at least that version.